A bypassed conflicts check stays visible until it is manually cleared: whenever `conflicts.override.by != null`, the matter is listed as having an active conflicts override, and that flag does not clear automatically. A different flag, conflicts unresolved, applies when `conflicts.status` is `pending` or `not-run` on a matter that is not closed. Both checks are among the anomaly rules of the `/portfolio-status` skill, part of the litigation-legal plugin in Anthropic's claude-for-legal repository.